A language-learning app is adding an admin screen where staff add a record for each learner, open it, browse all records, edit one and remove one. The developer wants these kept on Claude Models on Google Cloud (Anthropic managed), the platform that Anthropic operates.

User profiles cover four of the five buttons. Create, retrieve, list and update are supported on this platform. The Claude docs don't list delete for Claude Models on Google Cloud (Anthropic managed), so the remove button shouldn't be planned on the assumption that it works.

The calls also need the right route. The developer either uses the latest SDK client or calls the organization-level base URL, which this platform's documentation page covers. Older clients fail at user profile calls. The Python SDK before 2.3.0, for example, sends them to the workspace URL.